`.agent.id` is the field of a PagerDuty log entry used to work out what a particular user did. The pagerduty-api skill in Anthropic's claude-tag-plugins repository states that the PagerDuty API has no per-user log-entries endpoint. Its method is to list `/log_entries` over a time window, using `since` and `until`, and then filter the results on `.agent.id` on the client side.